Zapier for Real Estate covers more than contact records and lead follow-up. According to its Claude marketplace listing, the plugin can post new listings, and it can open a Dotloop loop when a deal goes under contract. Going under contract is the condition the listing attaches to opening the loop. The plugin is intended for real estate agents, teams and brokerages.